`events().streamStreaming(...)` and `events().send(...)`, both under `client.beta().sessions()` in the Anthropic Java SDK, run one Claude Managed Agents turn with live output when they are called in that order. The first opens the session's server-sent events (SSE) stream as a try-with-resources resource. The second posts the user message from inside the block. Swapping them can lose output, because the stream delivers only events that occur after it opens.

```java
try (var stream = client.beta().sessions().events().streamStreaming(session.id())) {
    client.beta().sessions().events().send(session.id(), EventSendParams.builder()
        .addEvent(BetaManagedAgentsUserMessageEventParams.builder()
            .addTextContent("List the failing tests")
            .build())
        .build());
    // read events from stream here
}
```